`schema_enforcement_failed` is a `stop_reason` value on Claude Opus 5.6 and Claude Sonnet 5.6, returned when structured output never ends up matching the JSON schema. The HTTP status is 200 and the response is billed. In a batch, the result is reported as `succeeded`. The Claude SDKs neither retry the request nor raise an API error, so application code has to look for the value itself. Amazon Bedrock differs and returns a 400 for this failure.

```python
if response.stop_reason == "schema_enforcement_failed":
    ...  # billed 200, no SDK retry, no API error
```